**Does the SDK's message thread helper keep retrying until the thread works again?**

It doesn't loop; it replays once. Message threads are a best-effort beta feature of the Messages API, and a replay means sending the whole conversation again in a new create request. The Anthropic SDK helper does this from the copy it keeps in memory when it meets one of three errors:

- `thread_not_found`
- `thread_already_continued`
- `thread_continue_in_flight`

Other thread errors aren't on that list. By default, `thread_fingerprint_mismatch` and `thread_unsupported_request` reach your code. A dropped stream isn't retried either; call the helper's send method with no messages to re-send the interrupted turn.